`default_headers`, `extra_headers` and `ANTHROPIC_CUSTOM_HEADERS` supply header maps to the `anthropic` Python SDK. When upgrading from 0.x to 1.x, each map needs two checks: whether the same header appears in duplicate casings, and whether any value is `bytes`. The map below, with made-up header names, shows both conditions.

```python
headers = {
    "X-Team": "a",
    "x-team": "b",    # same header, different casing
    "X-Job": b"42",   # bytes value
}
```